# Troubleshooting: a Managed Agents trace is missing spans

**Symptom.** OpenTelemetry tracing is set up in the Anthropic SDK, yet the trace for a Managed Agents session shows less than you expected.

**Rule out the model first.** SDK tracing, where the SDK emits spans in your application, is available on every Claude model. Switching models will not add the missing spans.

**You see the events you sent but not the agent's model requests.** That matches the scope of SDK tracing, which follows the requests that leave your code, such as events sent to a session. What the agent does inside the session, including its model requests and the tools that the API executes, belongs to API tracing. Set up API tracing to see those steps.

**Tools run by the session tool runner have no spans.** Check the SDK language. Tracing of each tool that the session tool runner runs is provided by the Python, TypeScript, and Go SDKs.

**Your platform may not be covered.** For Amazon Bedrock, Amazon Bedrock (bedrock-runtime), Claude Models on Google Cloud (Google managed), and Microsoft Foundry, SDK tracing is listed for the Messages API only, with no Managed Agents entry.

**No SDK spans appear at all.** Register the tracer provider before the first call, and confirm that `ANTHROPIC_OPEN_TELEMETRY` isn't set to `false`.